**What the Usage page reports on Claude Platform on AWS**

**Usage** is the Claude Console page for token consumption on Claude Platform on AWS, viewable by model, workspace, and dimension. Its figures aren't always immediate, as data can take a few minutes to show up after a request. The page also covers Claude Code: the separate **Claude Code** page is unavailable on Claude Platform on AWS, so that usage is viewed here.